A site reliability team at a streaming service syncs Claude's instructions from Git into every Bundle on each merge. One Bundle always fails, even when the sync sends exactly the text that is already stored:

```text
bundle_id: the on-call bundle is edited in claude.ai
```

The Claude Tag API (beta, Claude Enterprise organizations only) returns this with status `400` and the code `bundle_on_call` in `error.details.error_code`. A Bundle has instructions, repositories, plugins, credentials and domain entries, and this one belongs to the organization's on-call setup. The API refuses changes to it, and it even refuses a request that would change nothing, which explains why the identical text fails too.

Retrying or rewording the payload won't get past the refusal. The team should leave the on-call Bundle out of the automated sync and make its changes in claude.ai.